Web fetch, Claude Platform's tool for retrieving webpages and PDFs, runs on every Claude model and is eligible for zero data retention (ZDR). Restrictions apply to Covered Models, and website publishers might retain request data, such as fetched URLs and request metadata, under their own policies. Versions `web_fetch_20260209` and later use dynamic filtering, where Claude writes and runs code to filter fetched content, so they are not eligible for Legacy ZDR or EFS ZDR by default. Setting `"allowed_callers": ["direct"]` turns dynamic filtering off:

```json
{"type": "web_fetch_20260209", "name": "web_fetch", "allowed_callers": ["direct"]}
```